The Claude changelog entry "Local tools are now available in Claude Code cloud sessions", dated November 30, 2026, carries three classification fields from Anthropic. Its Surface is listed as Desktop, its Department as Engineering, and its Account type as Individual. The entry describes a research preview in which cloud sessions work with files and run commands on the user's computer.